**Stream Session Thread Events on Google Cloud (Anthropic managed)**

Stream Session Thread Events, the beta Managed Agents endpoint for one thread's events, is served on Google Cloud (Anthropic managed) from `claude.googleapis.com`. The project and the workspace ID are both part of the URL path, and the bearer token comes from `gcloud`:

```bash
curl https://claude.googleapis.com/v1/projects/$ANTHROPIC_GOOGLE_CLOUD_PROJECT/locations/global/workspaces/$ANTHROPIC_GOOGLE_CLOUD_WORKSPACE_ID/invoke/v1/sessions/$SESSION_ID/threads/$THREAD_ID/stream \
    -H 'anthropic-version: 2026-10-21' \
    -H 'anthropic-beta: managed-agents-2026-04-01' \
    -H "Authorization: Bearer $(gcloud auth application-default print-access-token)"
```